**Q: Claude Desktop talks directly to the Claude API for us, with no custom base URL. How do I disable MCP tool search, and can I just drop a new managed settings file on each machine?**

For providers with no custom base URL in Claude Desktop on 3P (third-party deployments), turn off MCP tool search, the on-demand loading of MCP tool schemas, by setting `ENABLE_TOOL_SEARCH` to `false` in the `env` block of Claude Code managed settings on the device. The same method applies to Google Cloud's Agent Platform, Amazon Bedrock, and Amazon Bedrock Mantle.

Don't add new settings casually. New managed settings can replace Claude Desktop's policy, including the sandbox, so follow the procedure called "Add a key to Claude Code managed settings".